A team lead keeps losing her senior engineers' afternoons to new hires who need the codebase explained. Each hire takes a long time to ship anything, and she wonders whether an AI model could shorten that stretch.

Palo Alto Networks saw this change, according to its Claude Platform case study. With Claude on Google Cloud, new developer onboarding time dropped from months to weeks. The case study says Claude enabled new developers to understand complex codebases without extensive senior developer support and helped them contribute to production code faster. Where they had taken months to fully understand and contribute to complex codebases, they could contribute meaningfully within weeks. At the time, the company used Claude 3.5 Sonnet in its IDE (integrated development environment) code chat for complex tasks such as architectural explanation, and Claude 3.5 Haiku for real-time code completion.